Ylva writes tests for an agricultural software company and needs a mock of the reply that comes back when her service looks up a stored vault credential. She would like the mock to have realistic field names.

The example 200 response of the Claude API's beta Retrieve a Credential endpoint, `GET /v1/vaults/{vault_id}/credentials/{credential_id}`, gives her a model. It has nine top-level fields, and `archived_at` is null in it:

```json
{
  "id": "vcrd_011CZkZEMt8gZan2iYPQfSkw",
  "archived_at": null,
  "auth": {
    "mcp_server_url": "https://example-server.modelcontextprotocol.io/sse",
    "type": "static_bearer"
  },
  "created_at": "2026-03-15T10:00:00Z",
  "metadata": {
    "environment": "production"
  },
  "type": "vault_credential",
  "updated_at": "2026-03-15T10:00:00Z",
  "vault_id": "vlt_011CZkZDLs7fYzm1hXNPeRjv",
  "display_name": "Example credential"
}
```

The fields are `id`, `archived_at`, `auth`, `created_at`, `metadata`, `type`, `updated_at`, `vault_id` and `display_name`. Her mock includes no secret value, because real responses never return sensitive fields.